**Claude Fable 5.1, Opus 5.5, Sonnet 5.5, and Haiku 5.5 after a failed prefix check**

Claude Fable 5.1, Claude Opus 5.5, Claude Sonnet 5.5, and Claude Haiku 5.5 have two possible results when a thinking block fails the prefix check, the test that the content before the block hasn't changed, and `prefix_mismatch_behavior` is unset:

- **400 error:** the API rejects the request.
- **No error:** the failing blocks go to the model as any other input would. They are billed, and the model builds on reasoning about content that is no longer the same.